Claude Console is available at https://platform.claude.com/dashboard. For a ticket routing workflow, one in which Claude classifies customer support tickets by intent, urgency or other criteria, the Console is a place to start building. It is also a place to start evaluating that workflow. For more example code and detailed eval guidance, a separate resource exists: the classification recipe at https://platform.claude.com/cookbook/capabilities-classification-guide.